Fetching another page from the Compliance API's Activity Feed, chat, or chat message endpoints starts with the page just received: copy its `first_id` or `last_id` exactly. Cursors should never be assembled from object IDs, because Claude Platform expects them to be treated as opaque strings. The loop ends at a response whose `has_more` field is `false`. Until then, the copied value goes into the next request as `after_id` or `before_id`.